**Is it either/or between environment config and manual config in the Anthropic Java SDK? I'd like the base URL from the environment but the key passed in code.**

The two approaches can be mixed. Besides the static `AnthropicOkHttpClient.fromEnv()` shortcut, the client builder has a `.fromEnv()` method that you can chain with manual settings:

```java
AnthropicClient client = AnthropicOkHttpClient.builder()
    // Configures using system properties or environment variables
    .fromEnv()
    .apiKey("my-anthropic-api-key")
    .build();
```

Here `.fromEnv()` loads configuration from system properties or environment variables, which include `anthropic.baseUrl` and `ANTHROPIC_BASE_URL` for the base URL. The `.apiKey(...)` call supplies the Claude API key from your code, and `.build()` returns the finished `AnthropicClient`.